Questions about total cloud spend over any range, or about daily savings, costs, premiums and rebates, can be put to Claude in plain language. Invoices and allocation/showback reports can be explored the same way. Access to this savings and spend data for AWS, Azure and Google Cloud comes from Archera's connector in the Claude marketplace.